A plant manager opens the morning numbers at six and sees figures that look just like the day before. Was it a steady day, or did the overnight data never arrive?

The `daily-production-report` skill in Anthropic's Claude for Manufacturing plugin has a rule for this case. When last night's export did not land, the skill tells Claude to report the gap prominently, and its instruction is blunt: "Never silently reuse yesterday's data." The report also carries a required freshness banner directly under any safety blocks, never as a footnote.

A related rule covers partial data. If only one line's export is missing, Claude reports on the data that is there and names what is missing. The skill's wording is "Never let a section quietly shrink," so the manager is told which line is absent instead of reading a shorter table as if it were complete.